Staging and production at an event-catering company read the same configuration file for the allergen-card instructions they give Claude. One environment names the newest revision explicitly and the other leaves the field blank, and the developer assumes that blank is the safer choice.

It is not. For an Agent Skill entry in the Messages API `container["skills"]` list, omitting `version` and setting it to `"latest"` have the same effect: the request runs the Skill's newest version. That suits development, where each upload is picked up automatically during iteration. In production it is a risk, because a version uploaded by anyone in the workspace immediately changes what the live agents run.

The fix is to split the configuration. Staging keeps `"version": "latest"`, and production pins a specific ID such as `"version": "skver_01AbCdEfGhIjKlMnOpQrStUv"`.